**Q: Is a CCU some kind of reserved compute capacity? I keep seeing the term around Claude in Microsoft Foundry and wonder if I need to size it.**

There's nothing to size. CCU is short for Claude Consumption Unit, and it is a unit of measure used solely for invoicing on Marketplace Platforms.

Claude's model prices are listed per MTok, meaning per million tokens. When you reach Claude through certain Marketplace Platforms, such as Claude in Microsoft Foundry or Claude Platform on AWS, the invoice states your usage in CCUs rather than per MTok. Anthropic rates your token usage in USD and converts that amount into CCUs for the marketplace to bill.